**Does an approved link prove that a customer is billable?**

Not for an organization that pays through a cloud marketplace such as AWS, Google Cloud, or Azure. It may be stopped while trying to link your OAuth app, or it may link and then have every Claude API request billed to it refused. Organizations with nothing but a Claude subscription behave more simply: linking is never possible for them. Both behaviors belong to Linked billing, the beta capability of Claude Platform OAuth through which customers pay for your product's Claude usage from their own organization.